A systems administrator at a university has been caught twice by problems that crept up over days without paging anyone. Her workaround is a calendar reminder to look at the alerting dashboard and try to recall how it looked last time.

A Claude Tag routine, meaning scheduled work that Claude performs in a channel, replaces the reminder. The routine compares the alerting dashboard with its state at the last check. For anything new, Claude posts the same kind of investigation it gives a paging alert: what broke, why, and a proposed fix. A problem that builds slowly and pages nobody therefore still gets investigated. The routine posts only when something changed, so uneventful checks add nothing to the channel. Claude Tag needs to be in the on-call channel with monitoring connected.